**The "Result Displayed" step of an action**

"Result Displayed" is the fifth and final step of the action lifecycle in the Actions Specification (v2) for the email-agent demo in `claude-agent-sdk-demos`. An action is a specific operation that a user runs with one click in the chat interface. After the backend has executed it, the result appears as a new chat message and the UI updates accordingly.